# How to show web searches inline in a response

This guide uses Claude for Foundation Models, the beta Swift package that serves Claude through Apple's `LanguageModelSession` on the OS 27 betas. The goal is to print each search at the point in the answer where it took place.

**1. Turn on server tools.** Web search, web fetch and code execution are server tools: Anthropic's infrastructure runs them inside one round trip, so no tool code executes on the device.

```swift
let model = ClaudeLanguageModel(
  name: .sonnet5,
  auth: auth,
  serverTools: [.webSearch(maxUses: 5), .codeExecution]
)
```

**2. Walk the response entries.** Inside a `Transcript.Response` entry, a server tool call is represented by an empty text segment. The entry's `claudeServerToolActivity(for:)` method tells these apart. It gives back a `ClaudeServerToolActivity` for a server tool call and `nil` for every other segment.

```swift
for case .response(let entry) in session.transcript {
  for segment in entry.segments {
    if let activity = entry.claudeServerToolActivity(for: segment) {
      if case .webSearch(let search) = activity.content { print("Searched for \(search.query)") }
    } else if case .text(let text) = segment {
      print(text.content)
    }
  }
}
```

**3. Use the full list when position doesn't matter.** `session.transcript.claudeServerToolActivities` holds every server tool call in the conversation. The `content` of each activity describes the call, for example a web search's `query`, plus the search results after they arrive.

**4. Allow for late results.** A turn in which the model also calls one of your client-side tools can deliver the server tool's result in a later response. The per-segment method then returns the call without an `outcome`. Only `claudeServerToolActivities` joins that call to its result.